A security analyst at a dental services organization confirmed that no mailbox was ever connected for Claude in Slack. Then a scheduler mentions that she messaged Claude privately and it pulled details from her calendar.

Claude Tag, the Claude app for Slack, has a second path to outside tools: members' own claude.ai connectors, such as email or calendar. In a one-to-one direct message from a member who has connected a Claude account, Claude works on that member's own Claude account and can use those connectors.

Since Claude Tag is not covered by Anthropic's Business Associate Agreement, a healthcare organization should keep direct messages off. An Owner, the only role that can change this toggle, goes to `claude.ai/admin-settings/claude-tag`, selects **Edit** on the **Direct messages** row, and turns off **Allow direct messages**. Claude is then reachable only in channels.